An API key supplied to Claude Code can fail at two points. The API may receive it and reject it, which can happen with a key from the `ANTHROPIC_API_KEY` environment variable or one returned by the script configured in the `apiKeyHelper` setting. Claude Code may also stop a key from `ANTHROPIC_API_KEY` itself, before sending it. Both outcomes are reported under the same error, `Invalid API key · Fix external API key`, so that message does not always mean the API saw the key.